`web_search` is switched on differently depending on the Claude Platform product. In the Messages API, you add it as an entry in the request's `tools` array, and its settings, including `max_uses`, domain lists and `user_location`, are written on that same entry. Claude Managed Agents needs no such step, since web search is part of the agent toolset by default. The Managed Agents form comes without `max_uses`, `citations` or `cache_control`. A Messages API tool entry with a search limit looks like this in Python:

```python
tools=[{"type": "web_search_20250305", "name": "web_search", "max_uses": 5}]
```